References to the root schema fail silently in one position on Claude Mythos Preview and models at version 5.5 or lower. When `"$ref": "#"` sits outside `$defs` and `definitions` in a structured outputs schema, the API accepts it:

```json
{
  "type": "object",
  "properties": {
    "name": { "type": "string" },
    "child": { "$ref": "#" }
  },
  "required": ["name"],
  "additionalProperties": false
}
```

Claude can't nest a value at `child`, however. What appears in the output is empty or invalid, and no error is raised.